**Q: Some of our `platform_oauth_app_created` records in the Claude Compliance API have no `operator_service_account_id`. What is that field, and is something broken?**

Nothing has to be broken, since the field is optional. On the `platform_oauth_app_created` activity from `GET /v1/compliance/activities`, `operator_service_account_id` is the tagged ID of the app's operator service account. That is the account the app's back end authenticates as when it calls the Claude API.

The field is null or absent in two cases. One is when no operator service account was set at the time the app was created. The other is when the app uses Apple App Attest. Your code should handle both a null value and a missing key.